**"Get project document metadata" (Claude Compliance API)**

"Get project document metadata" is a Claude Compliance API endpoint that returns metadata for a project document and nothing more. The content body is not part of its response.

```
GET /v1/compliance/apps/projects/documents/{document_id}/metadata
```

A caller who needs the document's text content uses the sibling endpoint, which has the same path without the trailing `/metadata` segment: `GET /v1/compliance/apps/projects/documents/{document_id}`.